**Q: Once pptx-author finishes the deck, it emails it over to me or uploads it somewhere, doesn't it? I'd like it in my inbox.**

It does neither. The pptx-author skill in Anthropic's financial-services repository lists "No external sends" among its conventions and spells it out: "This skill writes a file; it never emails or uploads." Its work ends with a deck saved at `./out/<name>.pptx` and the relative path returned in Claude's final message, so that the orchestration layer can collect the file. Getting the deck into an inbox is outside what this skill does.